# Worked example: tool search and house instructions on a Foundry deployment

A company runs Claude Desktop as a third-party (3P) deployment on Foundry. Its staff connect many MCP servers, and the administrator has two goals: spend less context on tool definitions, and have Claude follow the company's writing conventions.

**Goal 1: save context.** The key `toolSearchEnabled` (boolean, "Enable tool search", since version 1.21459.0) makes Claude load an MCP tool's definition only when the tool is needed. On Foundry, tool search is off unless the key is `true`, so the administrator must set it.

**Goal 2: add conventions.** The string key `organizationInstructions` (since version 1.37937.0) appends as many as 3,000 characters to Claude's system prompt.

```json
{
  "toolSearchEnabled": true,
  "organizationInstructions": "Write dates as YYYY-MM-DD. Use sentence case in headings."
}
```

Claude is told that these instructions rank above a user's personal preferences. They are still guidance for the model, and the app does not enforce them as a control.

**The same first goal on other connections.** A gateway needs no entry, since tool search is on there until someone sets `false`. Vertex AI, Bedrock and Bedrock Mantle also have it on when the base URL points to Amazon's or Google's own host, a category that includes PrivateLink and Private Service Connect names. Any other base URL on those three providers requires `true`, as Foundry does. The key changes nothing on the Claude API, or on those three providers when no base URL is set.

**Before deploying,** the administrator notes that on Foundry this key switches Claude Code's other betas along with tool search.